# Decision guide: CLAUDE.md, skill, or slash command in Claude Code

Claude Code offers several ways to customize its behavior. A CLAUDE.md file holds instructions that load into every conversation. A skill is a `SKILL.md` file of instructions that loads on demand, when it matches the request. A slash command runs when you explicitly type it. Three questions sort most instructions among them.

**Should the instruction apply no matter what you are working on?**
Put it in CLAUDE.md. A rule such as "always use TypeScript's strict mode" has to be present in each conversation, and CLAUDE.md is the option that is always loaded.

**Is it specialized knowledge for one kind of task?**
Write a skill. Good fits include:

- the code review standards your team follows
- the commit message format you prefer
- your organization's brand guidelines
- templates for particular types of documentation
- debugging checklists for specific frameworks

**Who starts it?**
A slash command waits for you to type it. A skill needs no such trigger, because Claude applies it once it recognizes the situation.

| Option | When it takes effect |
|---|---|
| CLAUDE.md | In every conversation |
| Skill | When a request matches it, automatically |
| Slash command | When you type it |

The table shows why skills hold a position of their own among the three. CLAUDE.md loads regardless of the task, and a slash command depends on an explicit invocation. A skill alone is both automatic and tied to a specific task.